Thirteen tools make up the set Claude receives for working with one personal journal platform. Four begin with `get_`: `get_activity_sources`, `get_entity`, `get_transcript` and `get_week`. Another four begin with `list_`: `list_activities`, `list_entities`, `list_facets` and `list_transcripts`. Two are named for memory, `recall_memory` and `save_memory`, and the remaining three are `fetch`, `search` and `suggest_correction`. Together they belong to the solstone connector, which gives Claude access to a user's solstone journal.